# Code review: a Python client for List Compliance Group Members

This review covers a Python function that reads group membership from the Claude API over plain HTTP with the `requests` library. The submitted version follows, with `url` and `headers` supplied by the caller.

```python
def members(url, headers):
    body = requests.get(url, headers=headers).json()
    print("cursor:", base64.b64decode(body["next_page"]))
    for m in body["data"]:
        yield m["email"], m["created_at"][:10]
```

**Decoding the token.** The `print` line tries to look inside `next_page`. That value is an opaque pagination token, its format can change with no warning, and clients are not supposed to parse or interpret it. Its only job is to be sent back as the `page` query parameter. It can also be null, which would break the decode call.

**Stopping after one request.** Nothing checks `has_more`, the boolean that signals further records beyond this result set. A group that spans several pages would be silently truncated.

**Slicing a nullable field.** `created_at`, the time the membership was created, is an RFC 3339 date-time string or null. Slicing null raises an error in Python. The same caution applies to `updated_at`, the time the membership was last updated.

**Dropping fields.** A member object has four fields (`user_id`, `email`, `created_at`, `updated_at`), and the function exposes only two. Yielding the whole object lets callers decide what they need.

Suggested revision:

```python
def members(url, headers):
    params = {}
    while True:
        body = requests.get(url, headers=headers, params=params).json()
        yield from body["data"]
        if not body["has_more"]:
            return
        params = {"page": body["next_page"]}
```

Callers that format either timestamp should test for `None` first.